A front-end developer is launching a video page on a new web address for a film festival. He needs to check his player settings, try the stream, and see which licenses and domains are on record with Bitmovin.

The Bitmovin connector for Claude lists six Player tools, all prefixed `player_`. Two concern configuration, one renders a stream, and three concern licenses:

```
player_describe_player_config
player_validate_player_config
player_render_stream
player_get_license
player_list_licenses
player_list_license_domains
```

By name, he would look to `player_validate_player_config` for his settings, `player_render_stream` for the stream and `player_list_license_domains` for the domains. The six names come from the tool list on the Bitmovin connector's page in the Claude marketplace.